**One Claude setup for many languages**

Claude's multilingual capabilities streamline moderation for global customer bases by classifying content in various languages without separate models or extensive translation processes. The alternatives carry per-language requirements. Traditional ML approaches typically need a separate model or extensive translation for each supported language, and human moderation means hiring a workforce fluent in every language that is supported.